**`device control aggregate document` and `custom information document`**

These two nested Allotrope Simple Model (ASM) documents hold instrument settings. According to the Field Classification Guide of the instrument-data-to-allotrope skill, in the bio-research plugin of anthropics/knowledge-work-plugins, the `device control aggregate document` takes standard settings, while the `custom information document` takes vendor-specific ones, meaning fields that don't map to standard ASM terms. The guide's liquid handler example nests the standard fields like this:

```json
"device control aggregate document": {
  "device control document": [{
    "device type": "liquid handler",
    "device identifier": "Pod1"
  }]
}
```